**Worst case: our Key Vault key gets deleted. Anthropic keeps some fallback copy for restoring our Claude data, surely?**

Don't count on that. When an Azure Key Vault key serves as your customer-managed encryption key (CMEK) for Claude and that key is deleted, Anthropic can't recover the data it protects. Creating a new key afterward and switching to it isn't an option either. On Claude Platform, a key attached to a workspace can't be removed from that workspace or replaced. On Claude Enterprise, a key added to the organization can't be removed or replaced either. Setup also requires purge protection on the vault, and once that setting is on, it can't be turned off.